A game studio quieted Claude in its release channel during launch week, so that it answered only when mentioned. Afterward, a cleanup script tries to undo the change by blanking the value, and it fails with `400`.

The value is `reply_mode` in the Claude Tag API, a beta available to Claude Enterprise organizations only. It sets how Claude takes part in a Slack channel, and once a channel stores one, it can't be cleared. Sending `null` to a channel that stores a reply mode is what produced the error.

To bring back Claude's default behavior, the studio stores the `automatic` mode explicitly with Update Slack Channel:

```json
{"settings": {"reply_mode": {"type": "automatic"}}}
```

Under `automatic`, Claude reads the channel and replies when it can help. It can also stop reading a quiet or busy channel on its own.